Rafael set up his agency's LLM gateway quickly: it forwards every path upstream, using the same provider key as several other internal tools. Now two hundred account managers are about to receive gateway tokens for Claude in Outlook and PowerPoint, and he wonders what else those tokens unlock.

The Claude Office add-ins (Claude for M365) call only the endpoints listed for the gateway's API format, which for `gateway_api_format: anthropic` are `POST /v1/messages` and `GET /v1/models`. The token is not confined in that way. If the gateway also forwards other paths, such as the Anthropic API's file and batch endpoints, a user's gateway token can call them with the gateway's provider credential.

Two changes limit that reach. Rafael gives the gateway a provider credential from a workspace, account or project used only for this gateway, and he exposes only the listed endpoints to users' tokens.